The `budget` field on a Claude Managed Agents session create request requires every model involved to have a list price, since the cap is measured at public list rates. The request returns a 400 when the session's agent uses an unpriced model. The same 400 occurs when any roster agent, meaning an agent it may delegate to in a multiagent setup, uses one, and the advisor's model is included in the check.